An older .NET Framework billing service prints wrong subtotals for each customer group and has no page numbering. Oksana maintains it, and its DevExpress reports are assembled entirely in code.

Within the Dx Reporting plugin from the Claude marketplace, the skill that fits is devexpress-reports-core. It is for building, changing and fixing DevExpress reports in code with the XtraReports runtime API, and it applies to both .NET and .NET Framework, so her older service is included. Its topics include `XtraReport` classes, bands (the sections that make up a report), `XRLabel` and `XRTable`, expressions, group totals and page numbers. Her subtotal bug falls under group totals and her missing numbering under page numbers. Oksana gets the skill by adding Dx Reporting through the "Add to Claude" link on its marketplace listing.